**Q: Where do the files end up after an Earnings Reviewer run, and what are they called?**

Both land in `./out/`, named after the ticker. In the Earnings Reviewer managed-agent template from Anthropic's `anthropics/financial-services` repository, the `note-writer` worker produces two files:

```
./out/note-<ticker>.docx
./out/model-<ticker>.xlsx
```

The `.docx` file is the note, and the `.xlsx` file is the updated model. In each path, `<ticker>` is a placeholder for the ticker being processed. Although a different tier is named `model-updater`, it is `note-writer` that produces the spreadsheet as well as the note. That worker is the template's Write-holder, the one tier whose tools include `Write` and `Edit`.